**Coding usage in a team that doesn't code**

An operations manager reviewing usage for a communications office saw activity listed under Claude Code in older periods, although the staff only chat in Claude Desktop. In recent periods that activity is gone, and the Claude Desktop figure looks slightly higher.

A counting change in Claude for Government can explain this pattern. Release 2026.11.10.1 changed the **By product** table on the Analytics page, and the Organization Analytics connector, to count Claude Desktop's automatic chat titles and similar background requests under Claude Desktop, not Claude Code.

Earlier usage kept its original product. When the manager compares a period before the release with one after it, those background requests sit under Claude Code in the first and under Claude Desktop in the second, and her report should allow for that.